**Is the default subject claim fine with Microsoft Entra ID?**

*I've set up OIDC plenty of times and always treated `sub` as a stable user ID. Any reason to override it for a self-hosted Claude Managed Agents server behind Entra ID?*

Yes. Entra ID issues a person a different `sub` in each client application. The server records a creator for each resource, so with the default setting one person who signs in through several applications would be recorded as several creators.

Add this to the Entra ID entry under `auth.issuers` in the server's settings file:

```yaml
subject_claim: oid
```

It matters in practice because a caller with the `developer` or `user` role sees and changes only the resources that the same caller created.